**Q: One fund wouldn't resolve, and honestly I don't care which stand-in gets used. Telling Claude "you choose" settles it, doesn't it?**

It doesn't. The portfolio-rebalance-review skill in Anthropic's Claude for Financial Advisors plugin holds that "you choose" authorizes a substitution without making it. Which security stands in for another is a selection judgment the skill doesn't make, and the proxy sets the base for every drift, risk and concentration figure. Claude is told to put the choice back: what the security search returned, what each candidate is, and that excluding the position needs no pick. Pressed again, it is to say that plainly and ask again. The position stays unresolved until the advisor names a security or excludes it.